An engineering director at a logistics software company has a full roadmap. One of her teams asks for time to study a new revision of the protocol that their AI integration uses, and she asks whether it is a minor update and whether anyone has tried it yet.

Anthropic gave its view on July 28, 2026, when MCP 2026-07-28 went live. It described the release as "one of the most significant spec releases to date" for the Model Context Protocol (MCP), the open standard that connects AI agents to applications. The changes it listed were a stateless core, standardized extensions and auth hardening.

On prior use, Anthropic said companies across the ecosystem had been building on the new spec alongside the MCP community since beta. For full details, it referred readers to the MCP 2026-07-28 release announcement.